`MessageCreateParams` exists twice in the Anthropic Java SDK for the Claude API: once in `com.anthropic.models.messages` and once in `com.anthropic.models.beta.messages`. The simple name is identical, so the import decides which class the code gets. It has to match the client path, meaning the non-beta class for `client.messages()` and the beta class for `client.beta().messages()`.

When calling `client.messages()`:

```java
import com.anthropic.models.messages.MessageCreateParams;
```

When calling `client.beta().messages()`:

```java
import com.anthropic.models.beta.messages.MessageCreateParams;
```